Each CA fingerprint printed after revoking a Claude Enterprise MCP tunnel's setup token identifies the certificate authority (CA) of one install. Include stopped installs, as well as installs that share a cluster or host. On Helm, use the name and cluster context of the install in question; on Docker Compose, work from that install's deployment directory. An added host relies on its first host's CA. A forward proxy's CA isn't expected to appear among the fingerprints.